The prompt-improvement example on Anthropic's AI agents solutions page starts from this short prompt:

```
Classify all customer support tickets into the most relevant category. Here is the list of categories to choose from: {{CATEGORY_LIST}} Here is the content of the support ticket: {{TICKET_CONTENT}}
```

The requested change is "Please include a rationale for the classification." The longer result assigns a role ("an AI assistant specialized in classifying customer support tickets"), lists steps to follow, and wraps each variable in XML tags:

```
<category_list>
{{CATEGORY_LIST}}
</category_list>

<ticket_content>
{{TICKET_CONTENT}}
</ticket_content>
```